Halfway through a setup checklist, the developer of a theater's script-annotation tool decides to request the identity token from application code and skip the helper process. Which items can be crossed out, and which need a second look?

In Workload Identity Federation with Idira Secure Workload Access (SWA), this choice is a token provider: a function that fetches the JWT-SVID, the workload's short-lived identity token, from the SWA Agent. It replaces four steps: running spiffe-helper, setting the file-based environment variables, calling the Claude API, and checking the result. The provider versions are to connect to the agent's socket, set the rule, organization, service account and workspace ID variables, and call Claude with the provider.

The federation rule needs the second look. Its `subject_prefix` must match the workload's own SPIFFE ID, which can differ from spiffe-helper's. A provider also requires a third-party SPIFFE library and isn't available in every language.